**Default environment under Where it runs (PR Steward)**

The **Default environment** setting, found under **Where it runs** on the **Claude Ship** page of a Claude organization's settings, selects the environment where PR Steward builds and tests code. PR Steward is the service that pushes commits to pull requests to address review feedback, and tries to fix failing checks and merge conflicts. Pick an organization-shared environment here to give it a setup script, environment variables, or different network access. A single repository can override the choice: open that repository's **Edit** dialog and click **Change** beside **Environment**.